**`/compact` compared with `/clear` in Claude Code**

A long Claude Code session can shed extraneous context in two ways. Anthropic's guide "Using Claude Code: session management and 1M context" (April 15, 2026) notes that they feel similar but behave very differently.

| | `/compact` | `/clear` |
|---|---|---|
| Who writes what carries forward | The model | The user |
| What happens | History is replaced by a summary | A clean session starts |
| Effort | Low | More work |
| Suggested situation | Mid-task, bloated with stale debugging or exploration | A genuinely new task |

**Compacting.** The summary is lossy, but the user writes nothing, and Claude might be more thorough about including important learnings or files. Instructions can steer it:

```
/compact focus on the auth refactor, drop the test debugging
```

Compaction also happens unprompted. The context window is a hard cutoff, so near its end the task is automatically condensed into a smaller description and work resumes in a new window.

**Clearing.** The user records what matters, as in "we're refactoring the auth middleware, the constraint is X, the files that matter are A and B, we've ruled out approach Y". The resulting context is what the user judged relevant. The guide credits `/clear` with zero rot, referring to context rot, the degradation of performance as context grows.

**Where the boundary falls.** Anthropic's general rule is that a new task deserves a new session, because rot may occur even though 1M context makes longer jobs, like a full-stack app built from scratch, more reliable. Some related tasks still need the existing context. Writing documentation for a feature that was just implemented is one: a fresh session is possible, but Claude would have to reread those files, at greater cost in time and money.